**Q: Doesn't Claude for Government count someone as an active user whenever they open Claude Desktop? Even our past periods look different now.**

Opening the app stopped counting in Claude for Government release 2026.11.03.1. That release changed active user counts on the Analytics page and in the Organization Analytics connector to count a member only when Claude answered at least one of their requests in the period. A member who opens Claude Desktop without sending a message isn't counted. Past periods are counted the same way, so numbers for earlier periods can differ from figures you noted before the release.